To let a Claude Managed Agents (beta) agent act on your behalf through a remote MCP server, you supply the server's URL and authenticate the agent. Both steps can be done visually while the agent is being defined, before any code is written. They belong to the MCP servers part of the agent builder in the Claude Console.